**Empty conversation list after switching Office logins**

Abdul, a project manager, opens PowerPoint on his Windows laptop and finds that his past Claude conversations are gone. Yesterday he logged in to Office with a client-issued account to open a deck. He is ready to ask IT for a file recovery.

Recovery is probably unnecessary. On Windows, Claude for M365 splits its store by signed-in Office account, so the Office account is the first thing to check whenever chat history looks missing. Abdul should see which account Office is using and, if it is the client one, sign back in to his original account. That restores the history, with nothing to copy or repair.

If the account turns out to be correct and the history disappeared after a Microsoft 365 update, that is a separate case with its own troubleshooting.